Risk appetite and severity × likelihood are the first two questions of Pillar 1 in the in-house path of the litigation-legal `/cold-start-interview` skill (anthropics/claude-for-legal). Risk appetite is a one-sentence answer on how the company approaches litigation. It feeds `/matter-briefing` and `/portfolio-status`, setting how conservative or aggressive every matter briefing is when calling a matter's risk tier. For severity × likelihood the skill offers a default 3×3, with severity bands (dollar and non-dollar triggers) and likelihood bands. A user with no articulated framework can sketch one now or leave the default.